**Why Claude resumes work after a VS Code window reload**

Reloading a VS Code window while Claude is partway through a step cuts that step short. In the Claude Code extension, the restored session picks the step up again, and this is the default behavior on v2.1.274 and later. If you want to check or switch off this automatic continuation, the setting to look up is `claudeCode.continueAfterReload`.